`EnvironmentWorker.run()` is the SDK way to run the worker for a self-hosted sandbox in Claude Managed Agents (beta). Its counterpart in the `ant` CLI is this command:

```
ant beta:worker poll
```

A self-hosted sandbox places the execution of an agent's tools in your own infrastructure or VPC. It is declared with `config:{type:"self_hosted"}`, and the setup uses `ANTHROPIC_ENVIRONMENT_KEY`. Either the SDK method or the CLI command can serve as the worker.